**Does the clinical-trial-forecast skill actually execute code on my machine, or is it all chat?**

It executes code. When you run clinical-trial-forecast, a skill from Anthropic's anthropics/life-sciences GitHub repository that estimates whether a registered clinical trial will meet its goal, its agents write programs and run them on your own computer. That happens inside the Claude Science sandbox. Two things limit what the code can do: the sandbox itself, and the folders you grant access to. For that reason the skill's README advises granting only your run folder, which is the directory you create for one trial, holding your `uploads/` files and the `outputs/` the run produces.